**Model resilience versus deployment controls for prompt injection**

Prompt injection means hidden instructions, placed in content an agent reads, that steer the agent. The Claude models supported by Claude Managed Agents (beta), such as `claude-opus-5-6` and `claude-sonnet-5-6`, are inherently resilient to it, but model behavior does not count as a security control. A deployment limits the damage of a successful attempt by giving the agent the smallest tool set, keeping untrusted input away from powerful tools, and requiring approvals for risky actions. These controls lower the risk without removing it.